A family office analyst has a column of valuation multiples for several peers and wants summary rows that show the middle, the spread and the extremes. She has forgotten which Excel function gives which percentile.

The formula reference of the comps-analysis skill, in Anthropic's financial-services GitHub repository, lists the statistical functions for a comparable company analysis:

```excel
=AVERAGE(range)          // Simple mean
=MEDIAN(range)           // Middle value
=QUARTILE(range, 1)      // 25th percentile
=QUARTILE(range, 3)      // 75th percentile
=MAX(range)              // Maximum value
=MIN(range)              // Minimum value
=STDEV.P(range)          // Standard deviation
```

The second argument of QUARTILE settles her question: 1 returns the 25th percentile and 3 returns the 75th. The skill reads the 75th percentile as where "Premium" companies trade, the median as the typical market valuation, and the 25th percentile as "Discount" territory. She replaces `range` with her cells and verifies that the range is correct.